**`_set_agent_desired_state("continuous")` as a first attempt**

`_set_agent_desired_state("continuous")` was called before starting the agent subprocess in the first attempted fix for the stale `agent_state.json` problem in the long-horizon coding agent demo (anthropics/riv2025-long-horizon-coding-agent-demo, archived). The stale file held `desired_state: "pause"` from a previous session. LEARNINGS.md notes the limit of this call: it only updates the file if it already exists, and it is a no-op when the file is absent, for example on fresh EFS or on a first-ever run.